Two developers share work on a language-tutoring app that uses Claude. One has the full report script on her machine and the other has only the lighter one. They both want a scores file apart from the HTML page, and one was about to write a scraper that pulls numbers out of the rendered report.

The eval hill-climbing workflow in the claude-api skill (`/claude-api hillclimb`, repeated change-and-rerun rounds against a fixed eval) writes such a file in either setup. Both report builders, the full viewer `build-report.mjs` and the lite builder `build-report-lite.mjs`, write `trajectory/scores.tsv` in addition to their report. Each developer runs whichever builder applies, with `node` or `bun`, on the flow directory `.claude/hillclimb/<flow>/` after the round's eval runner has exited, and the file is produced as part of that build.